**Which hosts did Claude contact while working in the cloud? Can the Compliance API tell me?**

Only indirectly. For a Claude Enterprise chat that continues in a session in the cloud, the Compliance API has no endpoint that lists the network connections the session attempts. You can see network activity only through the tool calls and results that the endpoints return. In Get chat messages, those are `tool_use` blocks (the tool's `name` and `input`) and the `tool_result` blocks matched to them by `tool_use_id`. A subagent's web and connector calls are in the remote session transcript instead. Any list of hosts you build this way reflects what those calls and results show, and isn't a connection log.